A Claude Tag task, written by tagging Claude in from Slack, should name the outcome rather than the activity. The verifiable outcome goes in the first sentence, and Claude works out the steps. Compare two requests: "post the project status and tag me when it's up" has an end state Claude can verify, whereas "look at this" has none and invites an open-ended report.